A team that wants its mockups and prototypes to begin from components it already has needs to bring its design system (styles, fonts and components) into Claude Design, where Claude builds designs on a canvas beside a chat. The sync is started from Claude Code. The command to enter there is `/design-sync`:

```
/design-sync
```

Import quality depends on the input, so a messy codebase or an incomplete file will be visible in the output.